On a math homework site built in Rust, the design calls for two panels: a collapsible one with Claude's reasoning and a main one with the final answer. The developer has turned on extended thinking in her Claude API request and now needs the two kinds of output as separate strings.

The response already separates them. In the Claude Rust SDK (beta), `message.content` holds content blocks, each a variant of the `ContentBlock` enum. She loops over `&message.content` and matches on the variant. `ContentBlock::Thinking(block)` carries the reasoning in `block.thinking`, while `ContentBlock::Text(block)` carries the answer in `block.text`. In this code, `client` is the SDK client and `params` is her request with thinking enabled:

```rust
use anthropic::types::messages::ContentBlock;

let message = client.messages().create(params).await?;
for block in &message.content {
    match block {
        ContentBlock::Thinking(block) => println!("Thinking: {}", block.thinking),
        ContentBlock::Text(block) => println!("Response: {}", block.text),
        _ => {}
    }
}
```